**Does zero data retention affect which Claude model we can pick?**

*Our organization is on zero data retention with Claude Platform. Can I just swap in whichever current model looks best, or is there something to look at beforehand?*

For two models there is a check to make first. If your organization uses zero data retention, read the data retention requirements before you choose Claude Opus 5.6 (`claude-opus-5-6`) or Claude Fable 5.2 (`claude-fable-5-2`). The step is easy to miss, because Claude Opus 5.6 is the recommended starting model for most workloads and Claude Fable 5.2 is the most capable model, suggested for demanding reasoning and long-horizon agentic work. In your case the retention check comes before either choice.